A nonprofit's fundraising lead has just finished a brainstorming session with volunteers. The trustees expect slides on Thursday, while the designer who will develop the campaign prefers to keep working in Miro. The lead wonders how the ideas can leave the board they were created on.

If the session ran in Claude Whiteboards, the shared board for teams and Claude that Anthropic announced in beta on November 10, 2026, there are two routes out once the group is done. Claude can turn the board into a doc or a deck. Alternatively, the user can take the board into Lucid, Miro, or Vani by Zoho and carry on there.

A deck made by Claude from the board suits the trustees' meeting. Taking the board into Miro suits the designer, since Miro is one of the three named tools.